Kwame wants his library catalog agent to open links returned by one custom tool, `find_book`, and by web searches. His draft lists the tools as bare strings, like `["find_book"]`, all in a single list.

In the Claude API's beta Messages endpoint, the `url_sources` parameter of the web fetch tool `web_fetch_20250910` expects objects rather than strings. Each entry in the `tools` list of an `only` or `except` filter has the shape `{"type": "tool_reference", "name": "<tool name>"}`. The names come from the request's `tools[]`. Client tool names go under `client_tool_results`, and server tool names go under `server_tool_results`.

```json
{
  "type": "web_fetch_20250910",
  "name": "web_fetch",
  "url_sources": {
    "client_tool_results": {
      "type": "only",
      "tools": [{"type": "tool_reference", "name": "find_book"}]
    },
    "server_tool_results": {
      "type": "only",
      "tools": [{"type": "tool_reference", "name": "web_search"}]
    }
  }
}
```

Kwame splits his list this way, using the same names his `tools[]` entries carry.